`safeguards_storage` and `transcripts_storage` are the two storage fields in the Admin API request that turns on Enterprise Frontier Safeguards (EFS) for an existing workspace on Claude Platform. Both name the same bucket, in one request that attaches the bucket and turns off Anthropic Human Review. The spelling differs in some SDK languages: Java and PHP use `safeguardsStorage` and `transcriptsStorage`, while C# and Go use `SafeguardsStorage` and `TranscriptsStorage`.